Consistent, professional documents are easier to get from the Claude API when code does not have to be written from scratch for each job. Reusing proven code patterns saves time, and scripts already known to work make the output more reliable. According to the Claude Cookbook's October 14, 2025 tutorial, which demonstrates this in Python with `claude-sonnet-4-6`, such helper scripts come bundled inside Skills, the beta feature that packages instructions, code and resources for tasks like Excel, PowerPoint and PDF creation.